For a hotel group's onboarding portal, a PHP developer needs a picker listing every add-on the company could give Claude in Slack, with current choices ticked.

Two calls supply the data. The Plugins API returns the organization's plugin IDs as a paginated list, so the portal must page through it. It is not available to organizations with HIPAA readiness enabled. The current choices come from the Claude Tag API, which is in beta and open to Claude Enterprise organizations only. A Bundle, the group of instructions and access attached to Slack channels or workspaces, keeps its plugins in `plugin_ids`.

SDKs spell the field differently:

| Language | Field |
| --- | --- |
| PHP | `pluginIDs` |
| Java | `pluginIds` |
| C# | `PluginIds` |
| Go | `PluginIDs` |

The portal ticks each ID from the Plugins API that also appears in the Bundle's `pluginIDs`.